While debugging a recipe assistant built with Claude on Vertex AI, Aisha prints the passages that her system retrieves. One ends with "preheat the ov" and the next begins with "en to". She had sliced every cookbook into equal-length strings, and now she is patching broken boundaries by hand.

Her assistant is a RAG (Retrieval Augmented Generation) pipeline, which inserts retrieved document pieces, or chunks, into prompts. Equal-length slicing is size-based chunking, and cut-off words and lost context are its known weaknesses. The fix is overlap between chunks. Each chunk includes some characters from neighboring chunks, which preserves context better and avoids abrupt cutoffs. In practice, Aisha starts each new chunk slightly before the point where the previous one ended. With a chunk size of 150 characters and an overlap of 20, the second chunk begins at position 130 and repeats the last 20 characters of the first.